**Preparing a deposition outline with Anthropic's legal plugin**

A litigator who needs an outline for questioning a witness can ask for it with phrases like "prepare for [name]'s deposition", "depo prep for [witness]" or "build a depo outline". The work involved is gathering the witness's documents from the eDiscovery platform, arranging topics around the theory of the case and bringing out material for impeachment. In Anthropic's anthropics/claude-for-legal repository on GitHub, that job is handled by the deposition-prep skill of the litigation-legal plugin, which is invoked as `/deposition-prep [witness name]`.